A tooling developer has to map automated C bug reports onto ticket fields and needs to know the exact shape of each record. In the Claude Cookbook vulnerability detection agent (Claude Agent SDK, Python, April 22, 2026), that shape is `REPORT_SCHEMA`, which the final report step asks the model to follow:

```python
REPORT_SCHEMA = {
    "type": "object",
    "properties": {
        "findings": {
            "type": "array",
            "items": {
                "type": "object",
                "properties": {
                    "id": {"type": ["string", "null"]},
                    "category": {"type": ["string", "null"]},
                    "severity": {"type": "string", "enum": ["critical", "high", "medium", "low"]},
                    "file": {"type": ["string", "null"]},
                    "description": {"type": ["string", "null"]},
                    "recommendation": {"type": ["string", "null"]},
                },
                "required": ["id", "category", "severity", "file", "description", "recommendation"],
            },
        }
    },
    "required": ["findings"],
}
```

The top level is an object with a required `findings` array, and each item requires all six keys. `severity` is never null and takes one of four lowercase values: `critical`, `high`, `medium` or `low`. The other five fields are a string or null, so his ticket mapping must accept empty values there.